**Q: New to this. When I send a user off to approve Linked billing, where do they end up, and how does it decide which organizations to show?**

They land on the approval page, which is hosted on `auth.claude.com`. This page is part of Linked billing, the beta Claude Platform OAuth feature that lets a customer's Claude organization pay for your app's usage.

The choice of organizations comes from the browser session. The page works with whichever Claude account is currently signed in to that browser, and it offers only Claude organizations belonging to that account. So when a tester reports that the company organization is missing, the first thing to check is which Claude account their browser is signed in with.